A crash log from a property-maintenance bot shows the failure always coming at the same moment: just after the bot posts an update to a tenant. The bot runs on Claude Opus 5.6 and talks to tenants through a custom messaging tool. Once the tool reports success, the code grabs the model's written reply to store it, and finds nothing there.

This behavior is expected. When Claude Opus 5.6 gives its answer through a tool, such as one that messages the user, its response to the tool result might contain no `text` block, the part of a Messages API response that holds written output. The request itself succeeds, so no API error flags the case.

The developer should check that a `text` block exists before reading it, and skip the storing step when the response has none.